**If someone holds a token issued for a different service, what stops them from using it on my MCP server?**

In v2 of the MCP TypeScript SDK, that job belongs to the `expectedResource` option of `requireBearerAuth`, from `@modelcontextprotocol/express`. Your token verifier returns an `AuthInfo` object with a `resource` field, built from the token's audience as `new URL(claims.aud)`. That field is compared with `expectedResource`, which you set to your server's URL. Only tokens issued for this server are accepted, and a token meant for another service is refused.

```typescript
const serverUrl = new URL("https://mcp.example.com/mcp");
const requireAuth = requireBearerAuth({ verifier, requiredScopes: ["mcp"], expectedResource: serverUrl });
```

`verifier` here is your `OAuthTokenVerifier`.